Sam oversees a travel agency's support system and wants a clear briefing after two agents are combined, ending in a decision he can make quickly.

Anthropic's single-agent-loop-kit ends its merge step with a check-in laid out as in `SKILL.md`. Under Found, Claude reports the comparison table, every changed task with its cause from the trace, anything skipped, route changes, and edits to the main agent's prompt. Under Recommend comes keep, fix, revert, or more reps when unclear, with the reason, plus the next worklist item and its token estimate from the baseline (`estimate.py`, shown next to what this run used). Under Need is one question: "Keep it and go on to <next item>? keep and go on / keep and stop / fix / revert". Sam decides, and the item is ticked in `PLAN.md` with the numbers and his decision.